**Seeing a failed or skipped fetch without leaving the session**

A custom `ANTHROPIC_BASE_URL` or a third-party provider variable exported in a user's shell is a cause for Claude Code to skip fetching the organization's server-managed settings from Anthropic's servers. The fetch can also fail outright. A user in a running Claude Code session can see a failure, and some skip causes like those two, by running `/status`. The result appears on the `Managed settings (remote)` line, the same line that `claude doctor` prints in Claude Code v2.1.248 or later.